`stop_reason: "max_tokens"` in a Claude Messages API response reports that generation ended at the `max_tokens` limit that the request set. The content is truncated, and the application can send another request to continue it. This Python SDK example uses a limit of only 10 tokens:

```python
client = anthropic.Anthropic()
response = client.messages.create(
    model="claude-opus-5-6",
    max_tokens=10,
    messages=[{"role": "user", "content": "Explain quantum physics"}],
)

if response.stop_reason == "max_tokens":
    print("Response was cut off at token limit")
```

Requests that enable Resumable Messages (beta), where one turn can span several requests, follow that feature's own steps for this stop reason.